**My repo has skills committed under `.claude/`, and one of my project's cloud threads in Claude Code acts like they don't exist. A newer thread sees them fine. What gives?**

The thread's start date is a likely cause. In Claude Code Projects (public beta), cloud threads load skills, agents, and commands under `.claude/` from every project repository, but they skip them in cases such as these:

- The thread started before October 1, 2026.
- The thread started before December 8, 2026, and a repository name other than `.github` or `.permissions` starts with a dot.

For either case, ask Claude to start a new thread. Threads in a self-hosted environment skip them too, and there the fix is adding the skills, agents, and commands to the runner image.